A data engineer at a sports ticketing company loads security results into a warehouse. A colleague notices that one control is Passed on the Security posture page but failed in the warehouse table.

The mismatch is expected when an automatic control carries a Completed attestation, a person's sign-off that the control is done. The Claude Compliance API's security posture response (`GET /v1/compliance/organizations/{organization_id}/security_posture`) never shows such an attestation, and `attestation` is `null`. While it is in effect and the automatic check fails, the response gives `status` `failed`, even where the check alone would give `review`, and `rating` `failed`. The page displays the same control as Passed.

When the check passes, the response uses the check's own status with the rating `passed`. The engineer should note beside the table that its failed count can exceed the page's for this reason.